**From Claude's text to a Python list of keywords**

Search keywords written by Claude have to become a list that code can loop over. For easy parsing, the Claude Cookbook recipe "Retrieval-augmented generation using Pinecone", published February 18, 2024 for the older claude-2.1 model, has Claude return them as a JSON object. The prompt supplies the opening brace, so the code adds it back before parsing. Two lines of Python then extract the list, first `json.loads(keyword_json)` and then `data["keywords"]`.

```python
import json

keyword_json = "{" + get_completion(create_keyword_prompt(USER_QUESTION))
data = json.loads(keyword_json)
keywords_list = data["keywords"]
```

`get_completion` calls Claude, and `create_keyword_prompt` builds the request for keywords.